To keep her tuning honest, the developer of a Claude-powered aquarium-care assistant wrote extra test questions privately and held them out of the iteration. Their results scrolled past in the runner's log, and she plans to quote the average from there.

Held-out status grants no exemption. In an eval hill-climb, the process of improving a Claude app round by round against a fixed eval, any number that will be reported must land in the recorded `vN/` layout, the per-round directory, and never only in a run log. That explicitly includes privately authored held-out cases and their raw results.

The layout holds per-case results in `vN/results.jsonl`, the aggregate in `vN/summary.json` and transcripts in `vN/traces/<id>_rep<k>.json`. The wall between train and test is enforced by passing only train files to the analysis step, not by keeping test traces off the disk.